`Model: "claude-opus-5-6"` looked natural to a developer porting a greenhouse-sensor dashboard's code helper to Go, yet a bare string is the wrong shape for that field. When an agent is created for Claude Managed Agents with `client.Beta.Agents.New`, the Go SDK's `Model` field is a struct of type `anthropic.BetaManagedAgentsModelConfigParams`, and the model name goes in its `ID` field:

```go
agent, err := client.Beta.Agents.New(ctx, anthropic.BetaAgentNewParams{
    Name: "GitHub Assistant",
    Model: anthropic.BetaManagedAgentsModelConfigParams{
        ID: "claude-opus-5-6",
    },
})
if err != nil {
    panic(err)
}
```

The struct is written as a value, without `&`. An agent is a persistent object holding the model, system prompt and tools, so the developer runs this call once during setup. Later sessions, created with `client.Beta.Sessions.New`, reference the stored `agent.ID` instead of creating the agent again.